Kwame, a help desk technician at an engineering consultancy, is handling a ticket in which two colleagues disagree about how the company's Claude organization is configured. He wants the settings that are in effect, so that he doesn't have to rely on what either person remembers.

The Claude Compliance API retrieves the effective settings for an organization through this endpoint:

```
GET /v1/compliance/organizations/{organization_id}/settings
```

Kwame substitutes the consultancy's organization identifier for `{organization_id}`, the path parameter this endpoint uses, and sends a GET request. The parameter is spelled `organization_id` here, whereas the users and roles endpoints in the same group write it as `org_uuid`. The effective settings that come back give him something concrete to attach to the ticket when he replies to both colleagues.